A mobile developer posts that "tests are broken everywhere." The engineer on call cannot tell whether that means one build or the whole company's builds, and needs a number.

The first check in the example test-failures reference of Anthropic's On-Call Kit is called "Scope it." It goes to the metrics source and compares failure rate by pipeline over the last 6 hours with the same window yesterday. The comparison answers two questions: one pipeline or all, and one test or many. The reference writes it this way:

```
(query: {{metrics}} → ci.test.failure_rate by pipeline)
```

Here `{{metrics}}` stands for the metrics source. The kit's skills refer to capabilities and name no vendor, and a generated file, `STACK.md`, maps each capability to the tool that is connected. The query is part of the file's fictional example content, which a team replaces.